**How to move a programmatic tool calling workload from the Claude API to Google Cloud or Microsoft Foundry**

Use these steps when your application lets Claude call tools from code that it runs in a code execution container (programmatic tool calling) and you are changing platforms. The destinations covered are Claude Models on Google Cloud (Anthropic managed) and Microsoft Foundry (hosted on Anthropic).

1. **Write down the model you use today.** Only select models have the feature. On the Claude API, they are Claude Fable 5.2, Fable 5.1 and Fable 5; Mythos 5.2, Mythos 5.1, Mythos 5 and Mythos Preview; Opus 5.6, 5.5, 5, 4.8, 4.7, 4.6 and 4.5; Sonnet 5.6, 5.5, 5 and 4.6; and Haiku 5.5.

2. **Find it on the destination's list.** Both destinations share one list: Claude Haiku 5.5; Sonnet 4.6, 5, 5.5 and 5.6; Opus 4.5, 4.6, 4.7, 4.8, 5, 5.5 and 5.6; Mythos 5, 5.1 and 5.2; and Fable 5, 5.1 and 5.2.

3. **Handle the one gap.** Claude Mythos Preview is the single model that drops out. Its support for programmatic tool calling is listed on the Claude API and on no other platform, including Claude Platform on AWS. A workload on Mythos Preview must either stay on the Claude API or switch to a model from step 2, such as Claude Mythos 5.2.

4. **Keep building on the Messages API.** It is the API that carries programmatic tool calling on the Claude API and on both destinations.

5. **Confirm the tool version.** The code execution tool must be at `code_execution_20260120` or later.